The same Claude request shows up in two monitoring tools at a pet-adoption marketplace: the company-wide one and the matching team's own. A developer wonders whether the code is sending traces twice.

The duplication can come from how Claude Platform routes OpenTelemetry spans, the records that the Claude API emits for each model request and each tool use it runs. Routing follows the workspace where the Claude API request or Managed Agents session runs. The API sends the spans to every enabled destination that covers that workspace, where a destination is a configured OTLP endpoint with its credentials.

If one destination covers all workspaces and another covers the matching team's workspace, both receive that workspace's spans. To see where a request's spans go, identify its workspace and check which enabled destinations cover it.